**Distributing a local MCP server through Claude's directory**

To reach users through Claude's directory with an MCP server that is local rather than internet-hosted, the author puts the server inside a plugin and submits the plugin. The older route, a desktop extension listing, is deprecated. For that reason an author shouldn't prepare a local server as an MCP Bundle (MCPB) for submission to the Connectors Directory, since the directory no longer takes local servers in that packaging.